Throughput limits in Claude Tag govern how quickly threads can be started and messages delivered in Slack. They are separate from the spend limit, which caps how much the organization is charged and doesn't change how fast Claude can work. An organization with many busy channels can hit a throughput limit while its spend limit still has plenty of room.